A podcast producer has a recording of a past conversation with a guest and wants follow-up questions for a second episode. Her current method is to listen to the whole file, pause often and type notes by hand.

The Claude Cookbook notebook "Transcribe an audio file with Deepgram & use Anthropic to prepare interview questions!", published April 10, 2024, covers this job in Python as a two-stage pipeline. In the first stage, Deepgram, a speech-to-text service, transcribes the prerecorded audio file and the notebook saves the result as `transcript.json`. In the second stage, the notebook reads the transcript from that file and sends it to Claude through the `anthropic` Python package, which returns a suggested set of interview questions.

To use it, she makes her own copy of the notebook, points it at a URL for her recording, adds her Deepgram and Claude API keys and runs the cells in order.